**Avoiding repeated step-up failures in MCP**

An MCP client that asks for more scopes each time one operation on one resource is refused can fail the same way again and again. The 2026-07-28 Model Context Protocol authorization specification addresses this with two SHOULD-level recommendations for clients that perform step-up authorization. One is to cap how often a request is retried. The other is to keep a record of earlier tries at getting broader scopes. These measures are called retry limits and tracking of scope upgrade attempts.